Exploratory Analyses, section 9.4.9 of the clinical-trial-protocol skill in Anthropic's life-sciences repository, exists to generate hypotheses for future studies. It is neither powered nor adjusted for multiplicity, so results are interpreted with caution and the risk of false positives is acknowledged. Six types are included: exploratory endpoints, correlations between biomarkers and efficacy endpoints (Pearson or Spearman, with scatter plots), clearly labeled post-hoc subgroup analyses, responder analyses, dose-response analyses if there are multiple dose levels, and longitudinal analyses such as mixed models for repeated measures and growth curve analyses.